The Solutions Guide for Claude Code Action (anthropics/claude-code-action) collects ready-to-use automation patterns. The README names these: automatic PR code review, path-specific reviews triggered on critical file changes, external contributor reviews, custom review checklists, scheduled maintenance, issue triage and labeling, documentation sync, OWASP-aligned security-focused reviews, and DIY progress tracking, which creates tracking comments in automation mode. Each solution includes complete working examples, configuration details and expected outcomes.